Put the costly model on the work that cannot be checked cheaply. In personal injury drafting, a wrong date is easy for attorneys and staff to catch against the cited page, while a subtly wrong argument looks as polished as a correct one. This advice for builders of AI in specialized industries came from Emre Yamangil, EvenUp's Principal Machine Learning Engineer, in Anthropic's customer case study on EvenUp.